**Log formats in the Multi-Agent Research System demo**

`transcript.txt` and `tool_calls.jsonl` are the two log files of the Multi-Agent Research System, the Python `research-agent` demo in `anthropics/claude-agent-sdk-demos`. The transcript is human-readable and shows the agent, the tool and then the input:

```
[RESEARCHER-1] → WebSearch
    Input: query='quantum computing 2025'
```

The `.jsonl` file holds one JSON line per event, abbreviated here:

```json
{"event":"tool_call_start","agent_id":"RESEARCHER-1","tool_name":"WebSearch",...}
{"event":"tool_call_complete","success":true,"output_size":15234}
```

A `tool_call_start` event carries `agent_id` and `tool_name`, and a `tool_call_complete` event carries `success` and `output_size`.